**Which certificate to upload for a tunnel, and what Anthropic does with it**

Samira, a network engineer at a furniture manufacturer, has two files on her desk: her gateway's server certificate and the certificate of the internal certificate authority (CA) that issued it. She isn't sure which one her MCP tunnel needs from her.

The tunnel needs the CA certificate. When Anthropic terminates the tunnel's inner TLS session, it verifies the gateway's server certificate against the CA registered for that tunnel.

Her existing integration registers it through the Claude Admin API's beta endpoint `POST /v1/organizations/tunnels/{tunnel_id}/certificates`, sending `anthropic-beta: mcp-tunnels-2026-05-19`. The PEM text goes in `ca_certificate_pem` and must hold exactly one X.509 certificate with no private-key material.

This endpoint is deprecated and will be removed after a migration window; new integrations should use `/v1/tunnels` on the Claude API.